**Why Claude may decline connector tasks while other Slack work runs**

In an Enterprise organization, Claude Tag can keep handling ordinary channel work yet refuse any task needing a member's own claude.ai connectors, called personal connectors. Switching the thread to another model doesn't help, because the checks on those tasks depend on one specific model regardless of what the thread uses. An Owner or Admin should open the **Models** page at `claude.ai/admin-settings/models`, look under **Model access**, and make sure Claude Opus 5 is turned on.